**Choosing a destination for an agent's requests to Claude**

Amazon Bedrock, Google's Agent Platform and Microsoft Foundry are the cloud provider routes through which a company running its own agent service can reach Claude. Two other routes exist: sending model requests straight to Anthropic, or passing them to a gateway that the company owns. The choice among them belongs to the customer in self-hosted Claude Managed Agents, Anthropic's private beta from November 2026.